# Two CLI commands for serving a self-hosted environment

Claude Managed Agents is in beta on the Claude API and on Claude Platform on AWS, and it uses the beta header `managed-agents-2026-04-01`. When an environment has the type `self_hosted`, a worker process on your own infrastructure serves it. You do not have to write that worker from scratch, because prebuilt ones exist in two forms: the `ant` command-line worker and helpers in the SDKs.

The CLI worker has two commands, and they differ in how long they live.

`ant beta:worker poll` is the queue consumer. A self-hosted environment has a queue of work items, each of which represents a session, and this command claims them and runs every session inside its own process. Adding `--on-work` changes that behavior: the poller then hands each claimed item to a script that you name.

`ant beta:worker run` is the single-session command. It takes care of one session that has already been claimed, and then the process ends. That shape suits the entrypoint of a sandbox created for just one session.

To find its queue, the worker needs two values. `--environment-id` says which environment to poll, and `--environment-key` authenticates the worker with that environment. Both can come from the host's environment instead, as `ANTHROPIC_ENVIRONMENT_ID` and `ANTHROPIC_ENVIRONMENT_KEY`:

```bash
export ANTHROPIC_ENVIRONMENT_ID="<your environment ID>"
export ANTHROPIC_ENVIRONMENT_KEY="<your environment key>"

ant beta:worker poll
```

Started this way, with no `--on-work` flag, the poller runs the tools of each claimed session itself.